Agent-based workflows in which Claude works autonomously across several systems, covering tasks from customer research to content generation, grew out of a particular mindset. It comes down to asking, "What would you do if you could run Claude in your sleep?" That is how Reid Robinson, Lead Product Manager of AI, summed up Zapier's approach in Anthropic's case study on the company.